Some nightly runs of a crossword-clue checker return with no text at all, and token usage has jumped. The developer had turned Claude Sonnet 5.6 up to its top setting on day one:

```json
{"output_config": {"effort": "max"}}
```

Both symptoms match the known risks of that level. Effort has five levels on Claude Sonnet 5.6, and `max` can use many more tokens without a better result. It can also reach the `max_tokens` limit and return no text. Java and PHP call that limit `maxTokens`, while C# and Go call it `MaxTokens`.

For these reasons `max` is the level to try last. Begin at `medium`, the default, or at `low` if the code ran without thinking. Then compare quality and cost on actual clues across several levels before testing `max`.